A computer science student asks a career adviser whether makers of AI coding tools intend to do away with programmers. The adviser points to one company's stated position. Scott Dietzen, co-founder of Augment Code, said in Anthropic's case study, “Our vision from the outset was to augment, not replace human software engineers.” His reasoning was that humans deeply understand how software should evolve to meet business needs, and Augment wants to remove the technical barriers that slow teams down. The same piece shows where the company was heading. CTO Igor Ostrovsky said, “We’re building agents that can accomplish larger tasks independently while gaining deeper understanding of organizational knowledge and data.” Augment's tools use Claude on Google Cloud.